"AI Fluency: Framework and foundations" and "AI capabilities and limitations" both belong to the "Become AI fluent" group on Claude Academy. "AI Fluency: Framework and foundations" has 14 lessons and takes 4 hr. "AI capabilities and limitations" has 13 lessons and takes 3.5 hr. Each course includes 1 quiz and offers a completion badge.